The field reference for the claude-api skill's eval reports is `shared/evals/report/SCHEMA.md`. It is the place to check when an eval runner for a Claude app produces results that land in a different shape from the one the report builders read. One limit applies: a custom adapter for such results is a feature of the full viewer, `build-report.mjs`, alone. That viewer is not extracted with the skill and is usually absent, and the always-extracted `build-report-lite.mjs` does not offer the adapter feature.